CA expiry is your responsibility on every Claude Enterprise MCP tunnel. The CA is the tunnel's certificate authority, and you replace it in time for its deadline whichever certificate option you chose: setup token, your own CA, or your own server certificate. The setup token is no exception, even though the tunnel stack's setup component created the CA in that case.